`stream.Close()` is deferred as soon as a stream exists in the Claude API Go SDK. Take either pattern built on `client.Messages.NewStreaming`, the one that prints text as it arrives or the one that accumulates events into an `anthropic.Message`: the statement after the creation of the stream is `defer stream.Close()`, ahead of the `for stream.Next()` loop.

```go
stream := client.Messages.NewStreaming(ctx, params)
defer stream.Close()

for stream.Next() {
    // handle stream.Current()
}
```